A compliance officer at a plan with members in several states wants to know how a fraud screen decides which state's list of barred providers and which state's policies apply to a given patient. In the fraud-detection skill of Anthropic's anthropics/healthcare repository, that decision comes from the `enrolled_state` column of the `enrollment` table, the coverage timeline in the skill's canonical claims schema. The LOAD-CLAIMS.md guide defines `enrolled_state` as the member's state of enrollment, taken from the 834 enrollment feed or the member master. The value routes two things among the skill's deterministic detectors: the state-excluded-provider checks in D3, and the state policy lookup used by D4, D19 and D20. The officer can check the mapping for this column in `mapping.md`, which Claude shows to the user for sign-off before writing the converter.